**Q: I assumed any modern terminal could show pictures from a Claude Code mod, but mine just prints a faint caption. Isn't this supported everywhere?**

No, only three terminals draw a mod's `Image` element (the element for a PNG or raw pixels) as a picture:

* kitty 0.28 or later
* Ghostty
* iTerm2 3.5 or later, which also requires Claude Code v2.1.305 or later

The faint caption you're seeing is the fallback. In every other terminal, Claude Code shows the `Image`'s `alt` text, dimmed, in place of the picture. A supported terminal can still show that text under some conditions, for example inside GNU screen, in a background session, or in iTerm2 when fullscreen rendering is off.